**Q: I've found the raw data pipe in the Zoom Video SDK for Windows, but its subscribe call wants a "delegate". What am I supposed to write there?**

Write a class that implements `IZoomVideoSDKRawDataPipeDelegate`, the interface through which your app receives raw YUV frames. Two methods get overridden. Each frame is passed to `onRawDataFrameReceived` as a `YUVRawDataI420*`, and that is where your processing goes. On/off changes are reported to `onRawDataStatusChanged` as a `RawDataStatus`. The Windows API reference in the partner-built Zoom plugin (`anthropics/knowledge-work-plugins`) shows this skeleton:

```cpp
class MyVideoRenderer : public IZoomVideoSDKRawDataPipeDelegate {
    void onRawDataFrameReceived(YUVRawDataI420* data) override {
        // Process frame
    }
    void onRawDataStatusChanged(RawDataStatus status) override {
        // Handle on/off
    }
};
```

The delegate is the second argument to `subscribe(resolution, delegate)` on `IZoomVideoSDKRawDataPipe`.